`aws_iam_role.anthropic` and `aws_iam_role.transcripts_and_review` are the Terraform targets that remove the seven roles, with their policies, from an Enterprise Frontier Safeguards (EFS) S3 setup for Claude. Read "Stop using your bucket" in Anthropic's documentation first, then run this with the region and values you applied with:

```bash
AWS_REGION=us-east-1 terraform destroy "-target=aws_iam_role.anthropic" \
  "-target=aws_iam_role.transcripts_and_review" \
  -var "bucket_name=<bucket name>" -var "organization_id=<organization id>" \
  -var "region=us-east-1"
```

Add `user_profile_id` if you used it. The bucket, lifecycle rules and key survive: transcripts and review files keep expiring, and retained data remains until you delete it. Applying again with the same values restores the roles.